**Several items in our Claude Message Batches run came back `errored` after a teammate added `"prefix_mismatch_behavior": "error"`. Related?**

Quite possibly. With `"error"` set, a batch item resolves as `errored` when one of its thinking blocks fails the prefix check. That check fails if something before the block changed after Claude wrote it, or if a thinking block between others was left out or moved.

Before your teammate's edit, the setting was presumably unset. Unset items never get the "bound to a different conversation" 400: the API drops the invalid blocks or, on some models, can let them through. The new value surfaces mismatches that were previously absorbed, so look for what your code changes in those conversations. The setting is a beta feature, used with the header `anthropic-beta: thinking-binding-controls-2026-08-01`.